A Claude data export can't be imported into another personal Claude account. Anthropic also doesn't support migrating data between personal accounts. The case of joining a Team or Enterprise organization is different: much of a person's work, though not everything, can move directly into the organization's workspace without an export, provided both use the same email address.